A developer who runs a recipe-planning app is drafting next year's cost spreadsheet. She has added a row for a surcharge whenever Claude declines a request, and another row for a fee to pass the request to a second model. She can't find a figure for either row.

Both rows can be deleted. On Claude Platform, refusals (requests that a model declines) and fallback (getting the answer from another model) have no charge of their own. When a refusal is billed, it costs what any other request costs, at the prices of the model that ran it. Some refusals aren't billed at all, depending on their category and timing. A retry is charged separately at the second model's prices. These billing rules apply on every platform, so her spreadsheet needs only token counts and each model's prices.